Film subtitlers use a phrasing assistant whose developer handles a failed post-refusal resend by immediately trying again from scratch, discount abandoned. Two cheaper options come before that one.

With fallback credit (Claude API beta, header `fallback-credit-2026-07-01`), a refusal can carry a token that bills a retry on another model at cache read prices. If the API rejects a retry with a 400 error, the next attempt follows this order:

1. The original messages plus a continuation of the partial response, sent with the token.
2. The original messages unchanged, sent with the token.
3. The original messages with no token, billed at the normal price.

Step 3 is left out if server tools ran during the refused request, which shows up as `server_tool_use` or `mcp_tool_use` blocks in the refused content. A tokenless retry would run those tools again. In the Python SDK, the token travels in the `fallback_credit_token` parameter of `client.beta.messages.create`.